A ticketing company uses Claude Platform on AWS, and its platform engineer wants to start recording organization activity. She prefers doing it from a setup script, while her manager would just click a setting.

Both routes enable the Compliance API for a Claude Platform on AWS organization:

- **Console:** a user with the Admin role opens the Claude Console and turns on the **Compliance API** toggle on the **Compliance** page, `platform.claude.com/data-controls/compliance`.
- **API:** call Update Compliance Settings with AWS credentials.

The IAM requirement is identical either way. The principal, meaning the AWS identity making the change, needs the `UpdateComplianceSettings` action on `Resource: "*"`. The Admin role alone therefore does not settle it for the manager, whose principal needs that action too. The engineer grants it before either of them tries. Enablement is the only setup step for this kind of organization.